Cash and debt balances, share count, capex and working capital all need attention when new data goes into a financial model. Share count is updated for buybacks and dilution, capex (capital expenditure) is compared as actual versus estimate, and working capital changes are brought in. These four balance sheet and cash flow items are the ones that Claude is directed to update in the Plug New Data step of model-update, a skill in Anthropic's GitHub repository anthropics/financial-services.